Yuki runs the endpoint that checks her organization's Claude traffic. Since Tuesday it has received users' prompts but none of the responses, and she has spent an hour hunting for a bug in her own code.

A settings change may explain it, and the Compliance API's feed (`GET /v1/compliance/activities`) shows such changes. Her endpoint is called by Inference hooks, and the `inference_hooks_config_updated` activity records each creation or update of its configuration. Two fields matter to her. The boolean `enabled` says whether Inference hooks enforcement is on after the change. The string `enforcement_mode` says what gets inspected: `prompt_and_response` covers both prompts and responses, while `prompt_only` covers prompts alone.

If a record from Tuesday shows `enabled` as true and `enforcement_mode` as `prompt_only`, her symptom matches the configuration.